`gem install anthropic` adds the Anthropic Ruby SDK to a machine. The SDK supports the Claude API, so a Ruby program can send requests to Claude models through it. Installing the gem makes it available, and `require "anthropic"` loads it into the program, after which constants such as `Anthropic::Client` can be used.

```bash
gem install anthropic
```

```ruby
require "anthropic"

client = Anthropic::Client.new
```